**Q: Our CLAUDE.md already has build commands and a directory overview, but we keep tripping over missing env vars and odd quirks. Is there a suggested place to write that kind of thing down?**

There is. Among the eight CLAUDE.md sections recommended by the claude-md-improver skill, in the CLAUDE.md Management plugin of Anthropic's claude-plugins-official repository, Environment covers required variables and setup, and Gotchas covers quirks and common mistakes. Two more may round out your file: Testing covers commands and patterns, and Workflow covers when to do what. The skill advises using only the sections that are relevant. When it audits a CLAUDE.md, the project context file for Claude Code, missing environment setup and undocumented gotchas are among the common issues it flags.